A `cache_control` breakpoint on a message thread is permanent once sent: it can't be moved or removed. Message threads are a beta Messages API feature (header `message-threads-2026-08-12`) that keeps an append-only conversation on the server. If you place breakpoints on message blocks yourself, clean them up when you replay, that is, when you resend the full conversation in a new create request. Strip them from the earlier messages and keep one on the last block.